Mei operates the Kubernetes cluster at a media company, where self-hosted Claude Code runners run as pods. Their service account was copied from a deployment tool and still carries a cluster-wide role.

That role has to go before she finishes setting up the self-hosted Agent Proxy (public beta), which routes sessions to their allowed hosts. In a cluster that hosts the proxy, a runner, or the orchestrator for on-demand runners, an identity that sessions can use must not read Secrets, exec into pods, or create, change, or delete resources. The restriction applies in any namespace, not just the proxy's, and cluster-wide roles are excluded outright.

Mei goes through the runners' Kubernetes service account and cloud identity first. She then checks the proxy's cloud identity and the credentials kept in Claude Tag bundles or the secrets file, since sessions can use those too.